**We already picked our gateway in claude.ai on the Desktop 3P page. I assumed the next step was the usual server-managed settings setup for Claude Code. Is that right?**

No, your case follows a different guide. An organization that sets its provider or gateway at claude.ai under **Organization settings > Desktop 3P** (https://claude.ai/admin-settings/desktop-deployment) should use the Enterprise Admin Console guide instead of the instructions for server-managed settings.

The server-managed settings instructions cover the configuration that Owners on Claude for Teams and Claude for Enterprise plans enter under **Organization settings > Claude Code > Managed settings**. Because your provider or gateway is set through Desktop 3P, go to the Enterprise Admin Console guide for your setup steps.